# Customer Evaluations of Claude Fable 5 in Finance

Claude for financial services is Anthropic's offering for financial institutions. It addresses banking, insurance, asset and wealth management, and fintech, and Anthropic says it helps these firms improve how they serve clients and markets and how they manage risk. Anthropic's web page for the offering carries several customer statements about one model, Claude Fable 5. These statements are the customers' own assessments, and they look at the model from different angles.

The broadest judgment concerns finance as a whole. One customer called Claude Fable 5 "the strongest finance-first model we've tested, both on general finance and reasoning," and described it as "a notable step up."

A narrower assessment came from trading analysis. The customer behind it said that Claude Fable 5 aced its evaluations "nearly across the board" and named four areas: factual lookup, conceptual reasoning, root-cause analysis and expected-value analysis. The customer added, "We haven't seen this kind of performance before."

Two further statements deal with work that runs over many steps. In the first, a customer said that Claude Fable 5 delivered more capable engineering in fewer turns than prior models, where a turn is one round of the model's work in an exchange. The setting was Claude Code, in which that customer's employees run complex multi-agent workflows daily. In the second, what stood out to the customer was how little friction there was as Claude Fable 5 executed multi-step workflows. Compared to other models, this customer said, Claude Fable 5 also showed an emergent ability to pull complex data and to perform with an efficiency that was not previously possible.